Before the Product Legal plugin from the Claude marketplace can review launches against a user's risk calibration, it has a step for learning that calibration. In that step it links to the launch tracker and goes through past reviews. A fresh install and the onboarding of product counsel are both occasions the listing gives for running it. The skill that does this work is `cold-start-interview`.